**Where essential facts go before a conversation is summarized**

Picture an agent hours into a task whose earlier turns are about to be condensed into a summary. Information it cannot afford to lose, such as its list of remaining steps, is preserved when it has been written to a file that exists outside the conversation. Meanwhile the summarizing itself keeps the working context small, and the client tracks nothing to make that happen. This division of labor is the reason to consider giving a long-running Claude agent both server-side compaction and the memory tool.